Site reliability engineer Dmitri suspects that one particular commit caused last night's slowdown. He wants an annotatable view loaded with that real change instead of placeholder lines.

The playground skill's diff review template, in the playground plugin of the GitHub repository anthropics/claude-plugins-official, lists three steps for pre-populating a diff viewer for a specific commit. The first is to run this command, with the commit in place of `<commit>`:

```
git show <commit> --format="%H%n%s%n%an%n%ad" -p
```

The second step is to parse the output into the `diffData` structure, the template's JavaScript array of files, their hunks and their lines, which is what gets rendered. The third is to include the commit metadata in the header section, where the template's layout shows the hash, message and author/date.

With those steps done, Dmitri can click lines of the actual commit and comment on them.